Each time a client polls, updates or cancels a task on a Model Context Protocol (MCP) server that implements the Tasks extension (`io.modelcontextprotocol/tasks`), the server has to confirm who is asking and whether that client may access the task. Both authentication and authorization are MUST-level checks, and they cover every task-related request. SEP-2663, the proposal created on 2026-04-27 that defines the extension, gives this rule the name auth binding.